**What does interleaved thinking actually change, and does it cover only the tools my own code executes?**

Interleaved thinking changes the placement of thinking blocks in a Claude API tool loop. It doesn't unlock multi-step tool use, because Claude can chain tool calls with it or without it.

Its scope is wider than your own tools. Interleaved thinking covers both client tools and server tools. The server tool case affects response handling, since one response can hold thinking blocks between its calls. A parser that looks for thinking only at the start of the content would miss those later blocks, so iterate over the full list of content blocks when server tools are in play.